**I thought the Messages API was the only way to build on Claude. A coworker says there's another one?**

Your coworker is right. There are two ways to build with Claude: the Messages API and Claude Managed Agents, which is now in beta.

They differ in how much you write yourself. With the Messages API, you write each request, and if you are building an agent, you write the agent loop too. With Claude Managed Agents, the loop and the tools are run for you. It also reads files you upload, and it has prompt caching and compaction built in. If you take the Claude Academy course on giving Claude the right context, expect its lessons to use the Messages API rather than Claude Managed Agents.